A retry loop around Claude API calls needs a rule for which responses to resend. Stop on 400, 401, 402, 403, 404 and 413, since none of those is retryable. Try again when Anthropic's service has an issue or is temporarily overloaded, which arrive as 500 `api_error` and 529 `overloaded_error`. Rate limiting needs one more check: resend a 429 `rate_limit_error` caused by too many requests, but exclude any 429 that a monthly spend cap triggered.